**`${CLAUDE_PROJECT_DIR}` in Claude Code plugins**

`${CLAUDE_PROJECT_DIR}` is a path variable that resolves to the project root. A Claude Code plugin uses it to reference project-local scripts and config files. It is one of three path variables available to plugins. The other two are `${CLAUDE_PLUGIN_ROOT}`, for files bundled with the plugin, and `${CLAUDE_PLUGIN_DATA}`, for data kept across plugin updates.